One, five and ten years are the periods an adviser has to show when advertising the performance of a portfolio or composite, with the portfolio's life used if it is shorter. No period may be given more prominence than another, and none may end before the most recent calendar year-end. Private funds are outside this requirement. It is one of the performance advertising checks in the Claude for Financial Advisors SEC compliance checklist, which reflects the rules as of July 2026.